**Comparison: Dynamic Routing and Multi-Agent Escalation**

Among the common hybrid agent architectures in Anthropic's Building Effective AI Agents guide, two pair a simple path with a multi-agent one. They are "sequential workflows with dynamic routing" and "single agents with multi-agent escalation." The remaining pattern on the guide's list of three is "hierarchical systems with parallel processing." A hybrid architecture here means a design that combines more than one basic pattern, and a multi-agent system means several agents working on a problem together.

| | Sequential workflows with dynamic routing | Single agents with multi-agent escalation |
|---|---|---|
| Base structure | A linear process | Simple agents handling routine tasks |
| What changes the path | Intermediate results | Edge cases |
| What happens then | Different agent types are invoked | A sophisticated multi-agent system is triggered automatically |

For dynamic routing, the guide gives a customer service example. The workflow might begin with classification. Depending on the complexity of the issue, it then routes to either a simple resolution agent or a complex multi-agent research team.

For escalation, the guide states a benefit: the pattern optimizes costs while maintaining capability for complex scenarios.

The two designs differ in where the choice is made. In the routing example, the result of an earlier step determines which kind of agent receives the issue. Under escalation, a simple agent is already doing the routine work, and the multi-agent system is brought in when that agent encounters an edge case.